**I installed the Claude Code extension in VS Code and its chat panel works. That should give me the `claude` command in my terminal too, shouldn't it? I get "command not found".**

No, the extension doesn't provide that command. The Claude Code VS Code extension bundles a private copy of the CLI (the command-line program) inside the extension directory. That copy serves the extension's own chat panel, and it is not added to PATH, the list of directories your shell searches for programs.

If the extension is all you've installed, `~/.local/bin/claude` will not exist. That location is where the standalone installer puts the program on macOS and Linux. To use `claude` from a terminal, run the standalone Claude Code install. If the command still isn't found afterward, check whether the install folder is in your PATH.